**"Anthropic could not assume the verify role", plus several trust policy failures. How many separate problems do I have?**

Possibly just one. In **Test setup** for Enterprise Frontier Safeguards (beta), a single AWS organization policy that refuses Anthropic can cause every failed check, and when a policy is the cause, the setup files need no change.

The following order applies if your roles don't have fixed names (such as `anthropic-efs-ingest`) or the bucket has passed the test before. First confirm that the AWS setup completed with the dialog's file or values, in the account and region you entered. Next confirm that you ran the dialog's command exactly as shown; if you changed the bucket name in it, tell your Anthropic account team. When both are correct, look for the blocking policy.